Among the common mistakes listed by `/setup-zoom-oauth`, the authentication skill in the partner-built Zoom plugin for Claude, the first is "Picking a grant before clarifying the actor and tenant model". The grant here is the OAuth grant flow that a Zoom app uses. The skill's workflow reflects the warning: determining the app model and who is authorizing whom is step one, and choosing the grant flow is step two.